Jonah, a technical program manager, is moving to another team and no longer needs the summary that arrives in Slack each weekday morning. He wants a simple way to tell the agent behind it to stop.

His summary comes from the daily-brief quickstart in `anthropics/claude-quickstarts`, which runs on Claude Managed Agents as a scheduled deployment. The last section of its example preferences file, `preferences.example.md`, is Stop condition:

```
## Stop condition

- Keep running until this line says `STOP`.
```

The agent is told to keep running until that line says `STOP`. Jonah changes the line to `STOP`, either in the Console or with `scripts/seed-preferences.sh`. The agent reads its preferences file at the start of every run, so the next run follows the change. Jonah has to make the edit himself, because the agent cannot edit the file.